**Change Plan: Repointing a Compose Host at a Different MCP Tunnel**

*Context.* Our Docker Compose host runs MCP tunnels (Claude Platform research preview) with programmatic access. Originally we left `TUNNEL_ID` unset, created the federation rule on the Claude Console's Workload identity page (`platform.claude.com/keys/workload-identity`), and let the setup component create a tunnel. Now the host should attach to another tunnel, one that a colleague created in the Console with **Set up programmatic access** turned on.

*What this change triggers.* Ordinarily `docker compose run --rm setup` can be repeated freely. `setup init` is idempotent over `data/`, which means it reuses the stored tunnel ID and certificate authority (CA) and never makes a second tunnel. Exactly two situations cause a new CA to be generated and registered: an empty `data/` directory, or a changed `TUNNEL_ID`. This change is the second one.

*Steps.*

1. Count the active certificates on the target tunnel in the Console. The cap is two. When both slots are taken, revoke one before going further.
2. Check which workspace the federation rule is scoped to. Setup falls back to the organization's default workspace, so a rule in any other workspace requires `ANTHROPIC_WORKSPACE_ID`. The same setting determines where a tunnel lands when setup creates one itself.
3. Export the values. `ANTHROPIC_IDENTITY_TOKEN` must also hold an OIDC JWT from this host's identity provider.

```bash
export TUNNEL_ID=tnl_...
export ANTHROPIC_FEDERATION_RULE_ID=fdrl_...
export ANTHROPIC_ORGANIZATION_ID=00000000-0000-0000-0000-000000000000
export ANTHROPIC_WORKSPACE_ID=wrkspc_...   # only for a non-default workspace
```

4. Run `docker compose run --rm setup`.

*Afterward.* Further runs with this same `TUNNEL_ID` and an intact `data/` keep the CA just issued and use no additional certificate slot. Emptying `data/` would generate another CA, and step 1 would apply again.